An open-source maintainer has finished the one-line summary for a Claude Code agent and now wants to spell out, inside the agent's main text, the typical situations it handles. He wonders how to lay them out.

For this, the agent-development skill in Anthropic's plugin-dev plugin offers the guide "Agent Triggering: Best Practices". It calls for a `## When to invoke` section in the agent body, loaded only when the agent is invoked, with two to four representative scenarios written as prose bullets. Each bullet opens with a short bold name, then describes in third person what just happened or what the user is asking for, and what the agent should do in response:

```markdown
## When to invoke

- **[Short scenario name].** [What the situation looks like — what just happened or what
  the user is asking for — and what the agent should do in response.]
- **[Short scenario name].** [Same.]
```